**We tried MCP tunnels early on. How can I tell whether the tunnel we still have in claude.ai dates from the research preview?**

Open the tunnel's page in claude.ai and look for any one of these signs of a research preview tunnel:

- The page shows a **Beta** badge.
- The page shows **Beta token**.
- The page has no **Connect tokens** section.

One sign is enough. If your tunnel matches, it has its own path, called upgrading from research preview. Read those upgrade instructions first, before you work on the configuration of the Claude Enterprise MCP tunnel stack.